Twenty-five is the batch size Claude is given for large lists when qualifying leads with the Common Room plugin. A long set of webinar registrants, for instance 100 rows, would be handled as four batches, with progress reported along the way. The rule closes the List Mode instructions in the plugin's prospect skill, which apply when a seller brings a list and gives no search criteria.